**Apple relay addresses in the sign-in with Claude `email` claim**

The `email` claim in an ID token from signing in with Claude, a beta service on Claude Platform, holds the address on the person's Claude account. That address can be an Apple relay address on `privaterelay.appleid.com` or `private.icloud.com`. Messages that the app sends might not reach such an address, so the app should ask the person for a contact address.